The prospect-to-order agentic function is a system Cox Communications was building for B2B (business-to-business) marketing as of its June 25, 2026 Q&A with Anthropic. Eric Pace, Cox's Head of AI, said it goes full lifecycle against an entire segment, "Not with humans at the helm, but with humans auditing the right parts of the flow." Pace identified this function as the moment that proves Cox's AI investment paid off.